**Governing spend and access for Claude Code on Google Cloud**

The webinar "How to control costs and show ROI for Claude Code on Google Cloud" treats cost governance as something set up in infrastructure. Its presenters configure the Claude apps gateway on Google Cloud, and that configuration governs two things: spend and access.

The webinar's best practices for controlling AI costs address both. On the spending side, it covers spend caps, which are limits on how much can be spent. A cap can apply to an individual user, to a team, or to the organization as a whole. On the access side, it covers model access rules, and these rules are enforced centrally.

A related topic is the quality of the data that a team reports. The webinar covers how to keep cost and access data accurate at the infrastructure level, so that reported numbers reflect the activity taking place across every developer's session.

The gateway also has a second role in the webinar, as a producer of data. Once the Claude apps gateway has been configured, the presenters show how the data it generates can be turned into a business case, one that the webinar describes as able to hold up under scrutiny. The order is configuration first and business case second, with the gateway's data connecting the two steps.